**Decision guide: controlling settings in a Claude Agent SDK session**

Configuration reaches an Agent SDK session through settings files, environment variables and the `options` object passed at session start. Two fields of the options object deal with settings, and they do different jobs. `settingSources` (TypeScript) or `setting_sources` (Python) chooses which existing sources load, and `settings` adds settings for one session.

**You want the team's shared configuration without personal preferences.** List only the project source. User and local settings are then skipped.

```typescript
const options = {
  settingSources: ["project" as const],
};
```

```python
options = ClaudeAgentOptions(
    setting_sources=["project"],
)
```

**You want project settings kept out.** Leave that source off the list and name only the sources that you want.

**You want to control which CLAUDE.md files the agent sees.** Use the same list. It selects CLAUDE.md files as well as settings files, so an edit made for one purpose affects the other.

**You want extra settings for a single run.** Use the `settings` option. Both languages accept a path to a settings file or an inline JSON string, and TypeScript additionally accepts a settings object.

| Need | TypeScript | Python |
|---|---|---|
| Choose settings sources | `settingSources` | `setting_sources` |
| Choose CLAUDE.md files | `settingSources` | `setting_sources` |
| Add settings by file path or JSON string | `settings` | `settings` |
| Add settings as an object | `settings` | use a path or JSON string |